**A coworker told me every failed Refresh in the Verification Portal is just a timing problem and waiting fixes it. True?**

That's true for only one of two cases. When you click **Refresh** on a linked cloud account and no Claude Platform organization gets linked, read the message, because it determines the fix.

- “No Claude Platform organization was found for this account”: if the organization was created recently, click **Refresh** again in a few minutes.
- “The Claude Platform organization on this account is already managed under another Verification Portal profile”: sign in as an admin of that organization, or contact Anthropic support.

Your coworker's advice matches the first message, and only for a recently created organization. The second message calls for an admin sign-in or a support request.